`.mcp.json` is the manifest of Anthropic's small-business plugin. It declares every connector in the router map so that Cowork's plugin page can list them. Cowork registers each declared server under the plugin's name, for example `small-business:trello` or `small-business:hubspot`, and does not always merge it with the same product the owner already connected to their own account. An owner can therefore see `Trello` (authorized) alongside `small-business:trello` (unauthorized). The plugin cannot make Cowork show one entry, since that is a platform behaviour.